Confirming a deployment of Claude for Microsoft 365 in Claude for Government is a short hands-on test. The administrator signs in as a user the add-in was assigned to, asks Claude a question about the open file, and confirms that Claude answers. The add-in opens Claude in a pane beside an Excel workbook, Word document, or PowerPoint presentation, and it is in early access in Claude for Government.